Amazon Bedrock's name for Claude Haiku 4.5 on the `bedrock-runtime` endpoint is `global.anthropic.claude-haiku-4-5-20251001-v1:0`. It goes in requests made through the InvokeModel and Converse APIs, which that endpoint exposes. The string contains the Claude API ID, `claude-haiku-4-5-20251001`, but adds `global.anthropic.` in front and `-v1:0` at the end. The shorter form is the one to use on the Claude API, while `bedrock-runtime` requests take the full Bedrock-style ID.